**First day with SpecSheriff. How does a repository get set up for it?**

Use the `spec-init` skill. SpecSheriff, the spec-anchored development plugin in the Claude marketplace, provides `spec-init` for the point when a project takes up the method. Setting a repository up with it covers four things: the repository's git hooks, the plugin declared for every clone, the repository's settings, and its own guidelines, which name the owner. Because the plugin is declared for every clone, the declaration is not limited to the copy of the repository you happen to be working in.